Four teams at a ski resort read the same stream of Claude Managed Agents (beta) events: lift operations in Go, the booking site in PHP, rentals in Ruby and accounting in Java. Each service picks out what the agent said and ignores the rest. After all four upgrade to the SDK versions for API version `2026-10-21`, the named value that each one compared against no longer exists.

Those names belonged to one-value enums, the single-member types of required fields, which these SDK versions remove. The JSON is the same, so each service compares against `agent.message` directly.

Go SDK v2:

```go
switch event.Type {
case "agent.message":
}
```

PHP:

```php
$event->type === 'agent.message';
```

Ruby SDK v2, which uses a symbol:

```ruby
event.type == :"agent.message"
```

Java SDK v3, where `_type()` replaces `type()` and returns a `JsonValue`:

```java
if (message._type().equals(JsonValue.from("agent.message"))) {}
```